A recruiter wants Claude's help drafting an email from her own account. Her team shares a channel with Claude, but she isn't sure that is the place for the request.

With Claude Tag, direct messages work differently from shared channels. A shared channel runs under an agent identity, meaning Claude's own accounts that an admin has set up for the workspace. A DM runs on the user's individual claude.ai account, with that user's connectors, that user's credentials and that user's name on the result.

Anthropic says this makes DMs the right place for tasks and tools that should never live in a channel, and names email drafts and software that only one person has a license for. The recruiter should message Claude directly, where her own connectors apply and the work carries her name.